**Nobody can send a message despite credits and seats in Claude for Government**

Credits and seats are not enough for messaging in a Claude for Government organization. At least one seat tier must meet two conditions together: it permits a usable model, and its usage limits cover a single request. An organization owner fixes a shortfall from the Seat tiers page, either adding a model or increasing the tier's limits, while Anthropic handles any tier that the owner is unable to edit. The Readiness page flags this situation with the check **Assign a model to your seat tier**.